SSE streams for Claude Managed Agents (beta) sessions, opened in TypeScript through `client.beta.sessions.events.stream`, deliver server-sent events about a turn, but their closing says nothing about whether that turn completed. A stream can fail with an error, and it can also end silently while the turn is still in progress. The client should open it again until one of two statuses arrives: `session.status_terminated`, or `session.status_idle` with a `stop_reason.type` that is anything other than `requires_action`.